**Which Claude SDKs dropped their single-member enums?**

*We maintain clients in several languages and I'm scoping the `2026-10-21` upgrade.*

Five SDKs are affected: C#, Go, Java, PHP, and Ruby, plus one flag of the `ant` CLI. Earlier versions gave a required field with only one possible value its own enum type containing a single member. In the SDK versions for Claude API version `2026-10-21`, such a field is a constant and its enum type no longer exists, so code that names the enum has to change.

The work is limited to your source code. Each SDK sends and reads the same JSON for these fields as it did before.